Deciding on the next experimental step depends on finding and summarizing the right data quickly, which matters to bench scientists and research associates. Planning a project calls for short summaries of work in progress and how it lines up with outside findings, which matters to team leads and project managers. Both groups are intended users of the Benchling integration, which connects Claude to Benchling R&D platform data.